**Q: How many tools come with the freee plugin for Claude, and which ones fall outside the freee_api_ group?**

The freee plugin's Claude marketplace listing shows 13 tools in total. Six of them begin with the prefix `freee_api_`, including `freee_api_get` and `freee_api_post`. The remaining seven are:

```
freee_auth_status
freee_clear_auth
freee_current_user
freee_server_info
freee_list_companies
freee_get_current_company
freee_set_current_company
```

Two of these seven have `auth` in their names, `freee_auth_status` and `freee_clear_auth`. Three refer to companies: `freee_list_companies`, `freee_get_current_company` and `freee_set_current_company`. The last two are `freee_current_user` and `freee_server_info`. All 13 belong to the plugin that connects freee's products to Claude for drafting, registering and analyzing data.